Siobhan keeps an onboarding guide for colleagues who contribute proposals (SEPs) to the Model Context Protocol (MCP). It is based on SEP-1850, and after hearing of a new process she is about to discard the whole thing.

Only part of it needs rewriting. MCP SEP-3398 (Release Cycle Updates, accepted 2026-10-14) updates the sponsorship and scheduling portions of SEP-1850. It retains canonical upstream pull requests (PRs), PR-based numbering, sponsor-managed statuses and the existing finalization requirements, so her notes on those topics still hold.

She also shouldn't expect older documents to be edited to match. Final SEPs remain historical records, and adopting the new process updates the current contributor guidance instead of rewriting them. For today's sponsorship and scheduling rules, her guide should point readers to the current SEP guidelines and Working Group guidance, which are to be updated before SEP-3398 becomes Final.